**Q: Two Inspector TUIs, both doing OAuth, second one dies with `EADDRINUSE`. Fix?**

Only one MCP Inspector TUI OAuth flow can hold the callback port at a time. The default listener is `http://127.0.0.1:6276/oauth/callback`, so a second concurrent flow fails with `EADDRINUSE`.

Override the address with `--callback-url` or the `MCP_OAUTH_CALLBACK_URL` environment variable. One option is a different fixed port per instance; remember that redirect URIs must exactly match what you registered. The other is port `0`, which gets an OS-assigned ephemeral port and suits authorization servers that register redirect URIs dynamically:

```bash
mcp-inspector --tui --catalog mcp.json --callback-url http://127.0.0.1:0/oauth/callback
```